**Q: I usually grab three or four names for a peer group and move on. How many does the initiating-coverage skill expect, and do they all have to be head-to-head rivals?**

It expects more than that, and the group can be mixed. The Task 3 valuation workflow of the initiating-coverage skill, in Anthropic's financial-services repository, tells Claude to identify 5-10 peer companies for the comparable companies analysis. Its template list starts with two direct competitors, then an adjacent player, a company with a similar business model and a regional competitor, and leaves room to add 3-5 more. The workflow also tells Claude to document the rationale for each peer selected, so every name on the list comes with a written reason for its inclusion.